**"Remove the sandboxes of earlier sessions": its place in a move to `closed`**

"Remove the sandboxes of earlier sessions" is a step of the egress gateway installation for self-hosted Claude Managed Agents on Kubernetes, and it is also required when an installed sandbox chart moves to `egress.mode: closed`. The move permanently deletes the `/workspace` files of every session, finished ones included. Before the step, let running sessions finish and copy out the files you need. After it, apply the edited values file:

```bash
helm upgrade cma kubernetes/chart --namespace cma -f cma-values.yaml --wait
```